**Finding which Claude Science featured skills were individually turned on or off**

To see which featured skills were individually enabled or disabled for members in the standalone Claude Science desktop app, read the Claude API's compliance activities at `GET /v1/compliance/activities`. Within a `ClaudeOrganizationSettingsUpdated` activity, an `updates` item lists skill ids as strings, before the change in `previous_value` and after it in `current_value`. An empty array and null both indicate no skills. The item is typed `claude_science_featured_skills_enabled_list_changed` for the turned-on list and `claude_science_featured_skills_disabled_list_changed` for the turned-off list.